`ManagedAgentsUserToolConfirmationEventParams` is the Claude PHP SDK class that answers a paused tool call in a Managed Agents session (beta namespace). Its `result` is `'allow'` or `'deny'`, and `toolUseID` is the ID of the paused call's event. A call is paused when its permission evaluates to `ask`. Reconnecting to the session does not remove the need to answer, and that includes any `ask` in the listed history with no confirmation and no result.

```php
use Anthropic\Beta\Sessions\Events\ManagedAgentsUserToolConfirmationEventParams;

$client->beta->sessions->events->send(
    $session->id,
    events: [
        ManagedAgentsUserToolConfirmationEventParams::with(
            result: 'allow',
            toolUseID: $event->id,
        ),
    ],
);
```